**Q: Why doesn't `run_analysis` show up among my merchant agent's tools in commerce-agents, and where are the tools defined anyway?**

The `run_analysis` tool is conditional. In the `merchant_agent` package of anthropics/commerce-agents, `tools/registry.py` holds the tool contracts in a fixed order, and it adds `run_analysis` when `enable_analysis` is set. The `enable_*` system switches belong to `MerchantAgentConfig` in `config.py`, so check the config that your deployment constructs.

A second file, `tools/presentation.py`, holds the payload schemas for the three built-in presentation tools. Chips are not in that file; they are in `commerce_common`. The contract for `run_analysis` itself, including the delegate's prompt and tools, is in `analysis.py`.